# How to give Claude an `AGENTS.md` file that others can edit (new conversations)

This procedure is for a harness on the Claude API that starts a conversation and wants Claude to see an instruction file or stored memory.

**1. Classify the file.** If you alone control it, a system message is acceptable. If your user expects Claude to follow it, a user message is acceptable. If other people can edit it and your user would not expect Claude to trust it, continue below: every version, the first included, must arrive in a `tool_result` block. Keep it out of `system`, out of user message text, and out of system messages, which Claude follows as your instruction.

**2. Declare a file-reading tool** in `tools` from the first request.

**3. Choose a delivery route.** You can tell Claude to read the file with the tool, leaving the file's text out of that instruction. Alternatively, write the call yourself after the next user message, so that the history runs in this order:

1. The `user` message.
2. An `assistant` message with a `tool_use` block for the declared tool, carrying an `id`.
3. Directly after it, a `user` message whose `tool_result` holds the file text and whose `tool_use_id` matches that `id`.

**4. Append updates.** Both messages stay where they are. When the file changes, add another pair with a new `id`.

**Why to do this at the start.** Each `thinking` block's `signature` records the conversation before it, and the API checks that record on replay. Removing a file later from the opening message or from `system` is an edit that invalidates all the conversation's earlier thinking. On the Claude API this has been observed as a 400 when `thinking.block_binding.prefix_mismatch_behavior` is `"error"`.